`pause_after_compaction` adds a third `stop_reason`, `compaction`, to the values on which a manual agentic loop for the Claude API continues. Without it, the loop keeps going on `tool_use` and `pause_turn`. Your code runs tools at `tool_use` only.

```python
continuing = ["tool_use", "pause_turn"]  # add "compaction" if you set pause_after_compaction
keep_going = response.stop_reason in continuing
run_tools = response.stop_reason == "tool_use"
```

A loop for async tools differs, as it also continues past `end_turn` while a call is running.